A junior developer followed her team's advice and ran Claude Code in a separate copy of the repository to build a new feature. The feature works, but it sits in another directory, and she is about to copy the changed files into the main project by hand.

Copying isn't needed. Her copy is a Git worktree, a complete copy of the project in its own directory that corresponds to a separate branch, here `feature_a`. Once the Claude Code instance finishes its feature, she commits the work in the worktree and merges `feature_a` into the main branch, just like merging any normal Git branch.

The same steps apply to every parallel instance. When the Claude Code session in the `feature_b` worktree is done, she commits that work too and merges its branch into main.